Taking an old domain off a Claude organization's list

Two years ago, Daniel's marketing agency partnered with a video company and let addresses ending in @framewright.example into its Claude organization. The partnership has ended, and while tidying up accounts he wants that address ending gone. He assumed he would need to write to support.

As an Owner, Daniel can do it on his own. Claude Team and Enterprise organizations keep a list of allowed email domains for their members, and Owners remove entries in the same window used for adding them. He clicks "Add or edit domains" under Domains, the control available to Owners of organizations that aren't using domain capture, and the "Update organization email domains" modal opens. There he finds framewright.example and clicks the trash can icon to the right of it.